# Five Common ASM Technique Schemas Compared

The Allotrope Simple Model (ASM) is a JSON standard for laboratory instrument data, with schemas organized by technique. According to the schema overview in the instrument-data-to-allotrope skill of Anthropic's bio-research plugin, the official ASM repository includes 65 technique schemas, hosted at https://gitlab.com/allotrope-public/asm/-/tree/main/json-schemas/adm. The names range across absorbance, flow-cytometry, gc-ms, lc-ms, mass-spectrometry, nmr, raman and x-ray-powder-diffraction. The overview gives details for five frequently used techniques.

| Technique | Schema path | Key fields |
|---|---|---|
| Cell counting | `cell-counting/REC/2024/09/cell-counting.schema.json` | `viable-cell-density` (cells/mL), `viability` (percentage), `total-cell-count`, `dead-cell-count`, `cell-diameter-distribution-datum` |
| Spectrophotometry (UV-Vis) | `spectrophotometry/REC/2024/06/spectrophotometry.schema.json` | `absorbance` (dimensionless), `wavelength` (nm), `transmittance` (percentage), `pathlength` (cm), `concentration` with units |
| Plate reader | `plate-reader/REC/2024/06/plate-reader.schema.json` | `absorbance`, `fluorescence`, `luminescence`, `well-location` (A1-H12), `plate-identifier` |
| qPCR | `pcr/REC/2024/06/pcr.schema.json` | `cycle-threshold-result`, `amplification-efficiency`, `melt-curve-datum`, `target-DNA-description` |
| Chromatography | `liquid-chromatography/REC/2023/09/liquid-chromatography.schema.json` | `retention-time` (minutes), `peak-area`, `peak-height`, `peak-width`, `chromatogram-data-cube` |

The path segments differ from row to row. Cell counting uses `REC/2024/09`, three techniques share `REC/2024/06`, and chromatography uses `REC/2023/09`. Two folder names differ from the technique label: qPCR data uses the `pcr` schema, and the schema given for chromatography is the `liquid-chromatography` one. The field `absorbance` appears among the key fields of both spectrophotometry and plate reader, but only the plate reader list includes `well-location` and `plate-identifier`.